**We cache hits for popular questions. Should Claude still call a retrieval tool?**

*Half our support traffic repeats the same queries, so the matching passages are already stored. The rest comes from a third-party search service that we call up front.*

In both situations the content is in hand before you contact Claude, so put it in the user message as `search_result` blocks. On the Messages API, this top-level method suits results cached from earlier queries, content from an external search service, and hits pre-fetched from your own search infrastructure.

Return search results from a custom tool when the content should be fetched at runtime, after Claude has seen the question and called the tool. The two methods can be mixed in one conversation. If you move to Managed Agents, only the tool route is available, because it accepts these blocks solely in tool results.